**Q: I just installed Xcode so I could try the simulator pane in Claude Code Desktop, and now it says no simulators were found. Did the Xcode install fail?**

No, that message means Xcode is installed but has no iOS simulators to list. The iOS Simulator pane (public beta on macOS) takes its simulated iPhones and iPads from Xcode, so it has nothing to show until they exist. The pane displays the setup steps to follow and checks each one off as it completes, which lets you see what remains. You can also install the missing piece manually by downloading the iOS simulator runtime from Xcode's settings or by running `xcodebuild -downloadPlatform iOS`.